**Phase 1 of competitive-analysis: ask before researching**

Phase 1 of the `competitive-analysis` skill in anthropics/financial-services is titled "Scope the analysis". It tells Claude to use the `ask_user_question` tool to pin down what the user wants before doing any research or building any slides, and not to guess. The tool takes up to 4 questions, and the skill asks for the answers to be gathered in one round where possible. Its stated reason is that a 20-slide peer benchmarking deck and a 5-slide market map both count as "competitive analysis" yet take completely different shapes.